**Q: My script creates a Claude Tag Bundle and the call timed out. I'll just add an `Idempotency-Key` header and retry, like I do with other APIs. Fine?**

That won't protect you. The Claude Tag API, a beta for Claude Enterprise organizations that manages Claude Tag in Slack, has no endpoint that takes an `Idempotency-Key`. Sending a create-Bundle request twice gives you two Bundles.

After a timeout or a `5xx` error on that request, don't resend right away. Wait briefly, then list your Bundles and check whether the one you wanted is already there. Resend only if it's missing. Listing is a `GET`, so this check needs a key with the `read:claude_tag` scope. Creating a Bundle is the one change in this API that isn't safe to repeat.